Flat-pack furniture buyers ask a Claude-based chatbot which screw goes where. Its maintainer reorders the prompt and gets a backwards-looking result: the conversations she had been studying score lower, while the ones she kept aside score higher. Each case was run only a couple of times. She is tempted to keep the edit, since the held-out number is the one that counts.

For this pattern, the `/claude-api hillclimb` workflow advises patience. The studied cases form the train split, the held-out cases form the test split, and repeated runs of a case are called reps. With few reps, train falling while test rises is treated as noise. She runs the same variant a second time. If train drops and test climbs again, the pattern has repeated and the change stays. If the second run shows something else, the reordering is not kept.